Asking for a new login, showing a cancelable login page, and offering a retry all give the person another chance to finish adding your connector in Claude. In the beta for signing up with Claude, these respond to three outcomes in turn: the email address matches an account that must be logged in to first, your sign-in request to `auth.claude.com` returns `access_denied`, or that request fails for another reason. What your authorization server retains in each case is Claude's saved authorization request.